When a Zoom Team Chat chatbot needs a button whose click triggers a webhook, the developer describes that button with a `text` label, a `value` and a `style`. One such button is shown below. Buttons written this way are collected in an `items` array, and the component that holds the array has the type `actions`. The Message Card Components Reference, from the partner-built Zoom plugin in Anthropic's knowledge-work-plugins repository, lists `actions` among its interactive components.

```javascript
{
  "type": "actions",
  "items": [
    { "text": "Approve", "value": "approve", "style": "Primary" }
  ]
}
```